Localizing a mobile app release into a new language takes many stages, and the developer at a meditation-app studio cannot tell from Claude's long replies which stages are finished. Asking "where are you up to?" after each message has become the workaround.

For particularly complex workflows, an Agent Skill (instructions for Claude kept in a `SKILL.md` file) can supply a checklist that Claude copies into its response and checks off as it progresses. A short instruction introduces the list:

````markdown
## Localization workflow

Copy this checklist and track your progress:

```
Task Progress:
- [ ] Step 1: Collect new strings
- [ ] Step 2: Translate the strings
- [ ] Step 3: Check placeholders
- [ ] Step 4: Review string lengths
- [ ] Step 5: Write the release summary
```
````

Each step then gets its own explanation beneath the checklist. The list serves two readers: it helps Claude keep its place in the multistep workflow, and it shows the developer what is done and what remains.